A community radio station's playlist machine has no Anthropic library on it, just a cron job that sends raw HTTP requests asking Claude for between-song announcements. With no package to upgrade, how does it get onto Claude API version `2026-10-21`?

Callers that skip the SDK pick the API version themselves, through the `anthropic-version` request header. It travels alongside the API key and content-type headers on the call to the Messages API:

```bash
curl https://api.anthropic.com/v1/messages \
  -H "x-api-key: $ANTHROPIC_API_KEY" \
  -H "anthropic-version: 2026-10-21" \
  -H "content-type: application/json" \
  -d '{
    "model": "claude-opus-5-6",
    "max_tokens": 1024,
    "messages": [{"role": "user", "content": "Introduce a jazz hour in two sentences"}]
  }'
```

If the job sends `2023-06-01` today, the header change should ship together with fixes for any breaking changes that affect it, once the job has been tested against `2026-10-21`.